**Sorting messy files by their contents**

A desktop covered in stray screenshots, cryptically named project folders and old downloads can be sorted by what is inside each file. Someone who wants that cleanup done for them can hand the job to Claude by starting a task in Claude Desktop and granting access to the desktop or a folder. Claude reads through everything, arranges it into tidy folders, and reports back on where the items ended up. It reaches those files through the desktop app only while that app is open.